**`transferTo` on a binary response body**

`transferTo(...)`, called on `response.body()`, sends the content of an Anthropic Java SDK binary response into whichever `OutputStream` it is given. The response is a `com.anthropic.core.http.HttpResponse`, such as the one returned by `client.files().download(params)`, and it is held in try-with-resources. The example uses a file stream from `Files.newOutputStream`, where `params` holds the download parameters and `path` is a string path, but any other `OutputStream` can take its place.

```java
try (HttpResponse response = client.files().download(params)) {
    response.body().transferTo(Files.newOutputStream(Paths.get(path)));
} catch (Exception e) {
    throw new RuntimeException(e);
}
```